Not every undocumented parameter travels in the request body. Some belong in the query string, the part of the URL that carries parameters, and the body-oriented tools of the Anthropic Go SDK (`option.WithJSONSet()` and `SetExtraFields`) are meant for JSON bodies. A Go program that must add a query string parameter to its Claude API call passes the request option `option.WithQuery()`.